Three outcomes are possible when checking PyPI before pinning the Claude API's Python SDK to 1.x. Published 1.x releases turn up, and the newest becomes the target. No 1.x release turns up, and nothing should be written, since the requirement would be uninstallable. Or the check cannot run at all, perhaps for lack of a network, and the upgrade proceeds with a range on `anthropic` that is flagged as unverified:

```text
>=1,<2
```